A supply-chain analysis agent was told to "use as many helpers as possible." Its developer now needs wording that asks for depth without maxing out the helpers or delegating a reply to "thanks."

Anthropic's Python orchestration mode example supplies it. Workflow is its tool for running subtasks as parallel agents, and these texts are sent as mid-conversation system messages, on models and platforms that support them:

```python
MODE_ENTER = (
    "Orchestration mode is on: optimize for the most exhaustive, correct answer rather than "
    "the fastest one. Use the Workflow tool on every substantive task, sized to the problem's "
    "natural decomposition rather than the maximum the tool allows. See the Workflow tool's "
    "description for standing consent, granularity guidance, and quality patterns. Work solo "
    "only on conversational or trivial turns."
)
MODE_EXIT = (
    "Orchestration mode is off. The Workflow tool's standard opt-in rule applies again."
)
```

The entry text ranks correctness and exhaustiveness above speed, ties fan-out size to how the problem naturally divides, and exempts conversational or trivial turns. The exit text restores opt-in.